**Q: What's the "intake form" in the claude-for-manufacturing plugin, and which skills touch it?**

It is one of the handoff contracts in the claude-for-manufacturing plugin, which lives in the GitHub repository anthropics/claude-plugins-official. A handoff contract defines the shape of data that one skill emits and another skill consumes. The intake form is emitted by the `customer-inquiry-intake` skill and consumed by the `quote-build` skill. It belongs to chain 1, RFQ to quote, the sequence that takes a customer's request for quote (RFQ) through to a quote. The contract is at version 7. Like the plugin's other contracts, it is kept as its own file, separate from both skills, because a contract owned by its producer drifts toward whatever the producer found convenient.